To make sense of a prompt and choose a fitting reply, a large language model such as Claude depends heavily on information stored in long lists of numbers. A greeting like "Hi" gets there in two steps. First it is converted to an ID such as 13347, which is its token. Then that ID is converted to a vector of scores across many dimensions, which is its embedding.